`output_config.effort` is Claude's effort setting, and changing its value can invalidate cached message blocks under prompt caching. On some models the tools and system caches are invalidated as well. Two cases leave the cache alone. Setting effort explicitly to the model's default is equivalent to omitting it and invalidates nothing. On models that support per-message effort, an effort change carried in a `role: "system"` message inside `messages` keeps the cached prefix intact.